`sandbox.allowNewRepositories` is a setting for macOS that was added in version 2.1.346 of Claude Code, Anthropic's agentic coding tool. When the setting is on, commands that run inside Claude Code's sandbox can clone git repositories, or create new ones, inside the user's project. The Claude Code changelog lists the setting for macOS and names no other operating system for it.